The profit sheet for a chess-coaching app suddenly looks too good. Since the company signed a Priority Tier commitment, its Claude cost per lesson has dropped to nearly nothing.

The sheet reads `GET /v1/organizations/analytics/cost`, part of the Usage and Cost Analytics API on Claude Platform (beta, header `anthropic-beta: analytics-usage-cost-2026-08-24`). Requests served under the commitment contribute zero token cost to `amount`, the discounted cost, and to `list_amount`, the list-price cost, because the commitment covers them. The commitment fee is billed separately and isn't in this data, so the developer has to add it to the sheet by hand.

Two kinds of charge still appear. Web search on those requests is billed at the standard rate. Requests beyond the committed capacity are served and priced at the standard tier.